The head of digital at a conglomerate once ruled out automating his websites. Each division has its own branding exceptions, the page building blocks number in the hundreds, and the publishing system is heavily customized. He wonders whether newer models change that.

Gradial's account in Anthropic's case study says the complexity ceiling has risen. Enterprise environments with hundreds of component types, conditional brand rules across business units and highly custom CMS (content management system) architectures previously required heavy manual support and are now within reach for agentic automation. The case study links this growth to Claude's reasoning improving with Opus 4.6 and Opus 4.7. Gradial co-founder and CEO Doug Tallmadge said: "Workloads that weren't feasible previously became possible. The better the model's reasoning, the more complex the tasks we can automate."